To tell what kind of file a Claude artifact export produced, the Compliance API feed (`GET /v1/compliance/activities`) labels it as `pdf`, `docx`, `pptx`, `xlsx`, `csv`, `html`, `markdown`, `text`, `image`, `video` or `zip`. A format outside those eleven is reported as `unspecified`. The set may grow, so code reading it should expect values it has not seen. The label is in the `export_format` field of the `claude_artifact_exported` activity.